**Where a proxy key may be typed or pasted**

A prompt that doesn't echo its input, running in your own terminal, is the only place to enter the key when you deploy Claude Code's self-hosted Agent Proxy to a Kubernetes pod. That rule covers both typing and pasting. Getting the key in the first place involves nothing specific to Kubernetes: follow the issuing procedure from the steps for setting up the proxy on a VM, then bring the value to the silent prompt.